# Decision guide: turn off, remove, or re-add a custom connector in Claude

A custom connector is a remote MCP (Model Context Protocol) server added to Claude by its URL. When you want to stop using one or change it, the right action depends on your goal and plan.

**You want Claude to stop using it for now.** Turn it off from the conversation. Click the **+** button in the chat interface, look for the connector under **Connectors** or **Plugins**, and switch its toggle off. Outside a project, the connector then stays off in your new chats too, until you switch it on again.

**You want it gone from your account on Free, Pro, Max, or Ultra.** Open your connectors page at claude.ai/customize/connectors/yours, select the connector, choose **Remove** from its three-dot menu, and confirm.

**You want it gone on Team or Enterprise.** Removal is an Owner's action and affects everyone in the organization. The Owner opens **Organization settings > Connectors**, opens the three-dot menu on the connector's row, selects an option such as **Remove from your team** or **Remove from your organization**, and confirms. Enterprise plans also allow this for a member whose custom role includes managing the organization's libraries.

**You want a new URL, OAuth credential, or request header.** None of these can be changed on an existing connector. Remove it by the route for your plan, then add it again with the new details. Members who signed in to the old connector will need to reconnect.